Renata leads security operations at a logistics firm. Her console shows every process on staff laptops, yet when an analyst asks Claude Cowork to run a script that cleans up shipment data, those shell commands never appear. The sensor on the laptop is healthy, so she suspects a gap.

The gap comes from how Cowork works. On a user's computer, Claude Cowork runs shell commands and code in an isolated virtual machine (VM), both on its own and within the unified Claude experience that brings chat and Cowork together. The endpoint detection and response (EDR) sensor already on that computer can't see inside the VM.

Her IT and security admins can run the EDR sensor inside the Cowork VM, so VM activity reports to the console her team already uses. The integration is in beta for Team and Enterprise plans on Claude Desktop.